`params.cache_control(CacheControl::ephemeral())` applies prompt caching at the request level in the beta Rust SDK for the Claude API. Called on `MessageCreateParams` itself, the setter caches the prompt up to the last cacheable block. This differs from calling `.cache_control()` on an individual block such as a `TextBlockParam`, where the developer chooses which block carries the marker.

```rust
use anthropic::types::messages::CacheControl;

let params = params.cache_control(CacheControl::ephemeral());
let message = client.messages().create(params).await?;
```